**Q: I'm listing what will and won't be in our Claude organization export. Does security center attestation data come along?**

It doesn't. Security center attestation data is excluded from Claude organization data exports, the exports that Primary Owners on Team and Enterprise plans start from Organization settings > Data and privacy.

For your list, the included side is the organization's conversation data and user data. The excluded side has the attestation data, the Word, Excel, PowerPoint, and PDF files that Claude creates, and any messages, files, or projects that were deleted before the export was initiated.